A sceptical medical director reads a bold statement in a trial forecast and has three reactions: "is that real? have others done it? could this be a misread?"

The style guide of Anthropic's Clinical Trial Forecast skill treats those as the reader's first questions and assigns each a place. The report text answers the first two. Every headline claim is set in its evidence and in real-world examples: the primary source with its exact figure and condition, and 2–3 named trials or programs, with ids, that actually did this or showed this number. The third question is handled by the verification pass, where misread checks happen and anything wrong is fixed or dropped. He should find the primary figure and the precedents beside the claim itself.